To keep the effort level in Claude Code from going above a chosen limit while still letting users select something lower, use the `maxEffortLevel` setting, which arrived in release 2.1.267. A limit can be written as a top-level setting, or separately for each model under `modelSettings`. No provider is exempt, so sessions running through Bedrock, Vertex or Foundry are capped as well.